**I ran the mcp-builder evaluation and can't find a report file anywhere. Doesn't it save one automatically?**

It does not. By default, `scripts/evaluation.py` in the mcp-builder skill of Anthropic's anthropics/skills repository prints its report to stdout, the standard output that normally appears in your terminal. To save the report to a file instead, add `-o` or its long form `--output`, followed by a file name. This command from the skill's evaluation guide runs a local MCP server over stdio and writes the report to `evaluation_report.md`:

```bash
python scripts/evaluation.py \
  -t stdio \
  -c python \
  -a my_server.py \
  -o evaluation_report.md \
  evaluation.xml
```